The tool call round trip in the Claude Messages API consists of two raw HTTP requests to `/v1/messages`. Request one carries the `tools` definitions and the user's question. When the model, for example `claude-opus-5-6`, responds with a `tool_use` block, which names the tool and gives its input, the caller sends request two with the tool's result.

```json
{"type": "tool_use", "id": "toolu_abc123", "name": "get_weather", "input": {"location": "Paris"}}
```

The result travels in a `tool_result` block:

```json
{"type": "tool_result", "tool_use_id": "toolu_abc123", "content": "72°F and sunny"}
```